`system.message` is not a valid seeding event for a session in Claude Managed Agents (beta). A session's `initial_events`, the array processed when the session is created, takes only `user.message` and `user.define_outcome`. The restriction is easy to miss because scheduled deployments have a field with the same name, and `initial_events` on a scheduled deployment does accept `system.message`. The two fields therefore differ in which event types they allow.